**I put our QA engineer on the app's Test users list. Is she now able to approve Linked billing for our test organization?**

**Answer:** Being on the list covers one of two conditions. In Linked billing (beta on the Claude API), the person who approves your OAuth app for the test customer, which is your second Claude organization, must hold the Admin or Billing role in that organization. Check her role there first.

The list is the other condition. Until your app is live, only people on its **Test users** list can link it, so the entry must be her Claude email address. Someone with the Billing role who isn't listed can't link a pre-live app, and a listed person still needs one of those two roles.